Say that a team on Claude Platform qualified for a single Enterprise Frontier Safeguards (EFS) user profile by holding its key and bucket and answering No about its end users. Later, someone proposes reusing that profile's ID with another key or another bucket. The team should decline. A whole-application user profile, meaning one profile that stands for the entire application, belongs with the same key and bucket that the team holds and with no others.